**Q: Does retention shift `updated_at` on a Claude Compliance API local session?**

Not while any part of the session is retained. `updated_at` is the timestamp (RFC 3339, UTC) of the session's last retained inference call, and it is always at or after `created_at`. When a session's activity spans the child organization's retention boundary, calls older than the boundary stop being reflected. Retention removes only the oldest calls, though, so `updated_at` is unaffected until the entire session has aged out.

`created_at` behaves differently: it tracks the earliest retained call and moves as old calls drop away. After all calls have aged out, `GET /v1/compliance/apps/sessions/local/{local_session_id}` returns 404.